**One of our MCP servers crashed mid-conversation and won't be back. Do I drop its tools from the next request?**

Leave them in. On models with preserved thinking, such as Claude Fable 5.2, the Claude API checks each replayed `thinking` block against the system prompt, `tools` and earlier messages that produced it, so taking a definition out of `tools` is an edit that invalidates that reasoning. Keep the definitions exactly as sent, and announce the withdrawal with a `tool_removal` block inside a `role: "system"` message appended after a user message. That block requires the beta `mid-conversation-tool-changes-2026-07-01`. If Claude calls one of the withdrawn tools anyway, respond with an ordinary "not available" error.